A solo consultant needs a small working app that she can copy and deploy for a client, but the Anthropic collection she opened is full of personal setups and demos. She has landed in anthropics/claude-code-playground, and its README redirects readers with other needs to other Anthropic repositories on GitHub:

- anthropics/skills: Agent Skills examples and the skills spec
- anthropics/claude-quickstarts: deployable starter apps to clone
- anthropics/claude-agent-sdk-demos: Claude Agent SDK demo apps
- anthropics/claude-cookbooks: API notebooks and tutorials
- anthropics/claude-plugins-official: installable Claude Code plugins

Her match is anthropics/claude-quickstarts. The playground's own demos tell how a result was made and are not meant as templates to fork. For documentation, the same README links to docs.claude.com and the Claude Code docs.